AngularJS RealWorld (AngularJS 1.5) was the codebase in a trial of Anthropic's code-modernization plugin for Claude Code that moved it toward React and TypeScript. The plugin found 79 business rules, 5 of them critical, and rewrote the articles service with 166 tests. Of 29 comparison cases against recorded responses of the real API, 23 were identical, 6 were differences approved as deliberate, and none was unexplained. The result was checked only by the build step itself; there was no separate verification run.